Files copied into a Claude Managed Agents (beta) cloud sandbox, the outputs of its tools, and any secrets or credentials stored there can all leave that sandbox when the environment's networking is `unrestricted`. What comes in is a concern too. A page the agent loads, a response an API returns, or other content it reads may carry instructions that steer the agent's next steps. That kind of steering by fetched content is called prompt injection.